`extension_c2995f3111e74882b7a7ef9def0a0266_<key>` is the attribute name an admin writes on a user, through Microsoft Graph, to give that user their own Claude Office add-in setting. Eight such extension attributes are already registered on Anthropic's Entra app (`c2995f31-…`), so no schema has to be created and the admin supplies only values. The add-in reads each value back from the user's ID token, where it appears as the claim `extn.<key>`.